**My wrapper throws on any status other than 200. Will that break when I remove an environment in Claude Managed Agents?**

Yes, it would treat a normal response as a failure. DeleteEnvironment in Claude Managed Agents (beta) responds with HTTP status 204, so add 204 to the statuses that your wrapper accepts for this route:

```
DELETE /v1/environments/{environment_id}
anthropic-beta: managed-agents-2026-04-01
```

Like every endpoint on the API, the request also needs an `anthropic-version` header, such as `2026-10-21`, and an API key. If you would prefer not to assemble the request by hand, the Python and TypeScript SDKs expose the operation as `client.beta.environments.delete`, and the Go SDK has `client.Beta.Environments.Delete`. The SDK adds the beta header automatically.